**Q: C# developer here. I deleted the `Speed` property from my Messages API call so that Claude Opus 5.6 runs at normal speed. Am I done?**

Check one more place. Moving a Messages API request for Claude Opus 5.6 from fast mode to standard speed involves two removals:

1. The `speed` parameter, which C# and Go spell `Speed`. You have already handled this one.
2. The `fast-mode-2026-02-01` beta header, if your code sends it.

If your code never sent that header, the first removal was all you needed. The cleanup matters because a Claude Opus 5.6 request that still carries `speed: "fast"` returns an error wherever fast mode isn't available for it.